**Q: I want each developer's Claude Code token use and cost flowing into our own monitoring dashboards as it happens. We have people on Enterprise, the Console, and Microsoft Foundry. Is there one approach for all three?**

Use Claude Code's OpenTelemetry export. It works on every setup: Claude for Teams or Enterprise plans, the Claude Console, and the cloud providers Amazon Bedrock, Google Cloud's Agent Platform, and Microsoft Foundry.

It is also the only option that streams per-user token and cost metrics into your own observability stack in near real time. Other per-user sources exist, such as the spend report CSV, the Enterprise Analytics API, the Console dashboard, the Claude Code Analytics API, and an LLM gateway, but none of them provides that near-real-time stream.